**Where Claude Enterprise usage and cost integrations can move**

A Claude Enterprise organization that pulls token usage and spend from the older analytics reports can keep doing so, because those reports are still supported despite their legacy status. The migration target is a pair of endpoints, `/analytics/usage` and `/analytics/cost`, which make up the beta Usage and Cost Analytics API. The legacy reports in question are the Claude Enterprise Analytics API's `usage_report`, `cost_report`, `user_usage_report` and `user_cost_report`, all found under the path `/v1/organizations/analytics/`.